"Show me what each leasing agent cost us, week by week," says the finance manager of a property management group on Claude Enterprise. The developer has already used the Spend Limits API to cap one agent and considers saving its numbers every Friday to build the chart.

That workaround stretches the wrong tool. Per-user and time-bucketed usage and cost reporting belongs to the Analytics APIs or the Usage and Cost Analytics API, so the weekly chart should draw from one of those.

The Spend Limits API, which only Claude Enterprise organizations can use, has a different job: setting members' spend limits, reading them, and handling members' requests for an increase. The developer keeps it for the screen where caps are changed and requests are approved, and builds the cost history on an analytics API.